# Reading an Event Log: One Approved Custom Tool Call in Claude Managed Agents

Suppose a Python client prints the traffic of a Claude Managed Agents session whose agent has a custom tool called `run_tests`. A custom tool is one that the developer's own program executes. The session announces the call and then waits for output. The log below marks events the client received with `<-` and events it sent with `->`.

```text
<- agent.custom_tool_use    id=sevt_abc123  name=run_tests  evaluated_permission=ask
<- session.status_idle      stop_reason.type=requires_action
-> user.tool_confirmation   tool_use_id=sevt_abc123  result=allow
-> user.custom_tool_result  custom_tool_use_id=sevt_abc123
<- session.status_idle      (another stop reason)
```

**Line 1** carries `event.name` and `event.input`, which the client hands to its own function once the call is permitted.

**Line 2** is not the end of the turn. The stop reason `requires_action` means the session is waiting on the client, so the loop keeps reading.

**Lines 3 and 4** are both required. Approving the call does not execute anything. Between those lines the client runs the tool. The ID is the same in both events, but the field name changes from `tool_use_id` to `custom_tool_use_id`. Line 4 in full has three fields:

```python
{
    "type": "user.custom_tool_result",
    "custom_tool_use_id": "sevt_abc123",
    "content": [{"type": "text", "text": "All 42 tests passed."}],
}
```

**Line 5** has a stop reason other than `requires_action`, and that is where the loop breaks.

Other permissions shorten the log. With `allow`, line 3 disappears and the result is the only outgoing event. If a person rejects the `ask`, line 3 says `deny` and line 4 never occurs. A call evaluated as deny produces no outgoing lines, since the server answers it. Permission policies on custom tools first shipped in `anthropic` 2.19.0.